**New to MCP here. When a server asks the client's model for text, can it set a system prompt and a length limit?**

Yes. In Model Context Protocol (MCP) Sampling, the server's `sampling/createMessage` request has `params` that can include `messages` (each with a `role` and `content`), `modelPreferences`, `temperature`, `systemPrompt` and `maxTokens`:

```json
{
  "method": "sampling/createMessage",
  "params": {
    "messages": [
      {
        "role": "user",
        "content": {"type": "text", "text": "What is the capital of France?"}
      }
    ],
    "modelPreferences": {
      "hints": [{"name": "claude-3-sonnet"}],
      "costPriority": 0.3,
      "intelligencePriority": 0.8,
      "speedPriority": 0.5
    },
    "temperature": 0.1,
    "systemPrompt": "You are a helpful assistant.",
    "maxTokens": 100
  }
}
```

In protocol version `2026-07-28`, this request is delivered inside `InputRequiredResult.inputRequests`. Since you're starting fresh, be aware that the same version deprecates Sampling and new implementations SHOULD NOT adopt it.